**An auth library always validates tokens no matter how I configure it, right? We plugged our own token request into one for Sign in with Claude.**

That assumption isn't safe. Once you replace a library's token request with your own, the library might skip two parts of the Sign in with Claude flow (a beta service): Step 2, the check of the callback's `state` and `iss`, and Step 4, the validation of the ID token, signature included. NextAuth.js v4 is a known case that does skip them, and other libraries might behave the same way.

Find out what your library still checks after the override. If those checks are gone, write them yourself: verify `state` and `iss` when the callback arrives, and validate the ID token, including its signature, before you create or link an account.